**Troubleshooting: a flood of `prefix_binding_mismatch` alerts after compaction**

**Applies to:** Claude API integrations on models with preserved thinking, such as Claude Mythos 5.2, Claude Fable 5.1 or Claude Haiku 5.5. On these models a `thinking` block's `signature` records the conversation that preceded it, and the API requires a match when the block is replayed.

**Symptom:** the monitor counts `prefix_binding_mismatch` entries, and the number climbs steadily in long conversations once the harness has compacted them.

**Why the count misleads:** a single edit leaves stale thinking blocks in the history, and each later request that replays one fails the same way. Many entries can come from one break. Change the alert to fire on the first entry per conversation, which tells you whether a conversation broke and at which turn.

**Likely cause:** look at the compaction scheme. Keeping a verbatim tail of recent turns behind a summary, or compacting in the background, has no natural append-only form without the `compact-2026-09-04` beta for on-demand compaction. If your model and platform offer that beta, measure its append-only form as a candidate scheme.

**What to gather:** your logs should already hold the `input_transformations` entries or the 400 errors, since those are logged under either value of `prefix_mismatch_behavior` (`"error"` or `"drop_block"`).

**What to do next:** compaction may be one of several causes. List each cause with the turns of reasoning it costs and rank the list by that figure. Address them with one diff per cause. Before and after each diff, compare the share of conversations with a break and the turn at which the first break occurs.